**From a decorated Python function to an in-process MCP server**

Decorating a function with `@tool` defines a custom tool in the Python Claude Agent SDK, but registering it with Claude also requires an in-process MCP server that holds it. For a decorated function called `convert_units`, a server named `converter` at version `1.0.0` is built in one call:

```python
from claude_agent_sdk import tool, create_sdk_mcp_server

converter_server = create_sdk_mcp_server(name="converter", version="1.0.0", tools=[convert_units])
```

The function that does the wrapping is `create_sdk_mcp_server`, which comes from the same `claude_agent_sdk` package as `tool`. TypeScript's equivalent is `createSdkMcpServer`.